**The system prompt as a control on tool triggering**

In the Claude API, the system prompt shifts how readily a model such as Claude Opus 5.6 calls tools while `tool_choice` is at its default, `{"type": "auto"}`. Three example instructions cover the range:

- `"Use your judgment about whether to call a tool or respond directly."` holds triggering at a conservative level.
- `"Use the tools to investigate before responding."` is a light nudge that raises tool use.
- `"Always call a tool first before responding."` is stronger and pushes tool use further.